A hobbyist game developer is clearing out plugins he no longer uses. He presses `y` at the uninstall question out of habit and nothing happens. He also wants to know whether uninstalling leaves unpacked server files behind.

Claude Code 2.1.326 changed both things. In `/plugin`, the questions for uninstall, remove and switch are now lists: he moves with the arrow keys, confirms with Enter, or cancels with Esc. The keys `y`, `n` and `u` no longer answer them.

As for leftover files, uninstalling a plugin now also deletes the files that were extracted from its MCP bundles, the `.mcpb` and `.dxt` packages. The exception is a bundle that another plugin also uses; in that case the extracted files stay.